**How to migrate from the legacy Claude code execution tool**

These steps apply to Claude API integrations that still send `code_execution_20250522`, the legacy version of the code execution tool, which ran only Python in a server-side sandbox.

**1. Change the tool type.** In every request that declares the tool, replace the legacy type string with `code_execution_20250825`. A later current version is also a valid target.

```diff
- "type": "code_execution_20250522"
+ "type": "code_execution_20250825"
```

**2. Check the beta header.** The legacy tool used `code-execution-2025-05-22`. Versions from `code_execution_20250825` onward require no beta header, so the upgraded request does not need it.

**3. Review response handling.** This step matters if your application parses responses programmatically. Once you upgrade, the API stops sending the blocks it previously used for Python execution. It sends new response types for Bash commands and file operations in their place. Search your code for `code_execution_result`, the legacy response type, and update those branches to handle `bash_code_execution_result` and the `text_editor_code_execution_*_result` types, where the asterisk stands for a part of the name that varies.

**4. Leave your Python workloads as they are.** The current versions are backward compatible. Python code execution that worked under the legacy tool continues to work exactly as before, and Python-only workflows need no changes.

In practice the migration touches two places: the tool declaration in the request and any parser that inspects response types. The Python tasks you ask Claude to perform stay the same.